**Guessing container names at a bike-rental startup**

The sole developer of a bike-rental app keeps a demand-forecasting agent on a Docker Compose host. When a session refuses to pause, she scrolls through container lists and tries to guess which one to kill.

No guessing is needed on a self-hosted Claude Managed Agents server. The label `cma-server.session` holds the session ID, which looks like `sesn_local_...`, so Docker can pick out the session's sandbox. Pause the session's own agent first, so that a new sandbox doesn't repeat the tool call. Then run this command with your session's ID:

```bash
docker kill $(docker ps -q \
  --filter label=cma-server.session=sesn_local_011CZkZAtmR3yMPDzynEDxu7)
```

When the filter matches nothing, check two things: the session ID and the Docker host. Afterward, force-stop the session's work item and replace the credentials that the sandbox could read.